Data handling eligibility for Claude's Messages API is tied to a named endpoint. The API is eligible for HIPAA readiness, and it is also eligible for zero data retention, subject to restrictions on Covered Models. When checking which requests those two statuses describe, the applicable endpoint to look for is `/v1/messages`.